If the client registrations on a server keep growing as people connect to it through a Claude custom connector, the connector may be using Dynamic Client Registration. Under that method, which works with most servers, Claude registers OAuth clients with the remote MCP server as users connect, so registrations are added over time. In the **Add custom connector** dialog it appears under **OAuth client** as **Register automatically** or **Automatic registration (DCR)**.